# Sign-off sheet for launching EFS on Amazon Bedrock

An approver can work through this sheet before declaring Enterprise Frontier Safeguards (EFS) live on Amazon Bedrock, where the feature is in beta. Each line states what to confirm and the rule behind it.

**1. No routed traffic includes PHI.**
EFS must not be used for traffic that carries protected health information (PHI). A Business Associate Agreement (BAA) with the cloud provider is not grounds for waiving this line.

**2. Retention for Claude Opus 5.6 was reviewed before setup began.**
This line applies when that model is in scope. How Bedrock retains data for Claude Opus 5.6 determines whether the model needs a bucket, so the review comes first.

**3. Every model without a bucket has an answer from AWS.**
For Claude Opus 5.6, the answer needed is AWS's confirmation that zero data retention is on, which makes the Amazon S3 bucket unnecessary for that model. For any other model, the Claude Opus 5.6 result can't be reused. AWS has to be asked before that model runs without a bucket.

**4. The organization's own S3 bucket is connected wherever one is needed.**
An `enabled` status in Bedrock doesn't satisfy this line. Before the connection, Bedrock holds copies of prompts and responses in storage managed by AWS, which isn't EFS.

**5. Cyber Verification Program requirements were checked.**
This line applies only when the organization intends to use that program. What the program needs on Bedrock has to be looked up for this platform.

A line that can't be confirmed stays open, with the name of the person who is following it up.